On a single Linux box in the back office of a wedding-venue business, two container setups sit side by side: the original one that let Claude check bookings, and its replacement. The part-time developer wants to switch off the original without leaving anything running on a timer.

The original is an MCP tunnel marked "This is a beta tunnel" in Claude Enterprise, deployed with Docker Compose. After members have moved and the old connectors are removed, the developer changes into the old install's directory and runs:

```bash
docker compose down
```

The directory matters, because a removal command run in the `mcp-tunnel-3` directory acts on the new install. The developer then removes the old install's renewal job from the host's schedule. If the old tunnel has other installs, each one is stopped the same way.